**Q: I'm new to this. I pasted the preview links from Canva's autofill response into a chat message as images, and they all showed up as gray boxes. What went wrong?**

Those links had most likely expired. According to the social-content-engine skill in Anthropic's small-business plugin, Canva's autofill response returns short-lived, authenticated CDN URLs from `design.canva.ai`, and they expire within minutes. The skill's example of the mistake is a markdown image like this:

```
![Hero 1](https://design.canva.ai/xxx)
```

By the time the message is shown, the URL has expired, so the image renders as a broken gray "Show Image" placeholder. In the skill's example, eight designs embedded this way all come out broken.